Deletion is what ends the life of a transcript in Claude Managed Agents, which is in beta. Until you delete it, the transcript remains, because the sessions that produce transcripts are stateful resources. The data handling status that accompanies this behavior is "Not eligible" for zero data retention, abbreviated ZDR. Self-hosted Managed Agents under Legacy ZDR is the only arrangement excepted from that status.